**Messaging another Claude Code session by name**

Reaching a second running Claude session got shorter in Claude Code 2.1.232. A user could type `@` in the prompt and name the session they wanted. If a bare name was an exact match for a single live session, delivery went ahead without the earlier step of confirming with a ref. In both cases the message travels through `SendMessage`, the tool that Claude uses to contact the named session directly.